`session_id` is `null` on a newly created, `pending` dream and points at a session once the dream is `running`. A dream is the research-preview memory curation job in Claude Managed Agents, and the session in question is the underlying one that runs its pipeline. Streaming that session's events shows in real time what the dream reads and writes. After the dream reaches a terminal state (`completed`, `failed` or `canceled`), the session is archived rather than deleted, which keeps its transcript available.